Two founders are releasing a meal-planning app next month. One wants to judge release week by how many people register, and the other wants to know whether those people do anything after registering.

Both views appear in the product launch metrics of the `campaign-plan` skill, from Anthropic's marketing plugin in anthropics/knowledge-work-plugins. Signups or trials measure adoption of the new product. Activation rate measures users who complete the key first action. Media coverage counts earned media hits. Social buzz covers mentions, shares and the engagement spike. Feature adoption measures usage of specific launched features.

Signups answer the first founder's question, while activation rate and feature adoption answer the second's. They might decide that saving a first meal plan is their key first action. Media coverage and social buzz then show how much attention the launch drew.